**Q: I thought the Box connector for Claude was read-only. Doesn't it just fetch files?**

It does more than fetch. Its tool list in the Claude marketplace includes `upload_file`, `upload_file_version` and `create_folder`, so the connector is not read-only. For reading files and folders, the Box connector for Claude has `get_file_content`, `get_file_details` and `get_folder_details`. What a user can do still depends on setup: existing Box permissions apply, administrators manage which tools are available, and binary file uploads and downloads require an administrator to enable the relevant Box MCP Server tools.